A remote Code session in Claude Desktop on 3P may fail to start even when the corporate launcher's file is executable and its value is well formed. The corporate launcher is the organization's program for starting Claude Code, and on a macOS or Linux host reached over SSH it faces further scrutiny. An administrator should look at whether it passes the version check and whether it runs its own copy of Claude Code. Together these are known as the checks on an SSH host.